Billing admins on Claude Enterprise get an email when a group has spent 50%, 75%, 95%, and 100% of its shared monthly amount. Once the amount is gone, members without another shared budget to draw on can't continue. Their usage resumes in one of two ways: an admin increases the amount, or the next month's reset arrives. These alerts and this pause belong to pooled group budgets.